Ingrid configured Claude Desktop on 3P to turn away SSH sessions on hosts where the sandbox cannot start, yet a tester opened one without trouble. Her administrator configuration sets `sshHostSandboxUnavailable` to `refuse`, has `*` in `allowedEgressHosts`, and leaves `allowedWorkspaceFolders` unset.

That combination is the exception. In an administrator's configuration, `sshHostSandboxUnavailable` applies unless `allowedEgressHosts` holds `*` and `allowedWorkspaceFolders` is unset. Both conditions must hold, so replacing `*` with specific hosts or setting `allowedWorkspaceFolders` takes her out of the exception.

She checks two more things. The key takes `warn` or `refuse`, and an unreadable value counts as `refuse`. Placement also matters: if a bootstrap server or the Admin Console delivers the configuration, the key belongs there, not in the MDM (device management) profile.